The deployment checklist for a public library's interlibrary-loan bot has one blank line left. Its Rust server must confirm that incoming notifications about the agent are genuine, and the operations person needs to know what to name the setting that holds the shared secret.

For Claude Managed Agents webhooks, the name is `ANTHROPIC_WEBHOOK_SIGNING_KEY`. It is an environment variable, and the Rust SDK reads it when the client is built with `Client::from_env()`. The verification call, a beta method, then needs only the request itself:

```rust
let event = client.beta().webhooks().verify(&body, &headers)?;
```

The secret is not among the arguments: `body` is the raw request body and `headers` are the delivery's headers. With the variable set and the client created through `Client::from_env()`, `verify` checks the signature and timestamp and returns the parsed event.